The revenue manager at a campground network adjusts nightly rates by the weekend and wants an assistant that thinks in dates. Her developer has seen only back-office demos built around shelves of products.

Claude for commerce, an open-source reference blueprint, pairs each example with a merchant portal, the operator-facing side, running on fictional data. The travel portal is the closest match, with an occupancy calendar and date-window rate moves.

The other portals address different operations. Retail offers a daily digest, staged restocks and listing fixes, and an analysis delegate over a SQL view. Telecom shows plan mix, price moves that state the lines affected, and protected regulated fees. Entertainment covers event pacing, hold releases that add real capacity, and fee-preserving price moves.

A rate move that the merchant agent proposes is staged and applies only after a person approves it outside the chat.